**SEP-2549 on invalid pagination cursors**

SEP-2549 (created 2026-04-09, Final), the Model Context Protocol (MCP) proposal that adds caching fields to list results, also covers pagination cursors that stop working. A cursor is the `nextCursor` value included in a paginated result. If it becomes invalid, for example when the server returns an error for a cursor that was previously valid, the client SHOULD discard all cached pages and re-fetch the list from the beginning. The current MCP specification and its changelog hold the authoritative requirements.